**Why an effort change doesn't begin on a tool-result turn**

In a tool-use loop on the Claude API, a developer might add an effort-changing `system` message after an `assistant` turn, send back only `tool_result` blocks, and find that the new level hasn't begun. Tool results alone don't qualify as new input, and the switch waits for a `user` turn that has some. Once it takes hold, it remains active until another message sets a different level. These timing rules belong to per-message effort, a beta feature.